**Is a "maximum 12 words per sentence" rule safe to keep in my system prompt?**

*I wrote it for an earlier model, and I'm migrating to Claude Fable 5.2.*

Review it before you carry it over. Claude Fable 5.2 follows style rules closely, and a hard limit on sentence length can make its prose choppy. A strict cap like yours is that kind of limit. The effect comes from the prompt alone, with no code change involved. Run some typical requests on Claude Fable 5.2 and read the output. If the sentences come out clipped, the cap is the first line of the prompt to reconsider.